**Q: If a claude-code-playground demo was built before a model's launch, can it go into the repo as it was, results and all?**

No. The entry README template in Anthropic's claude-code-playground repository sets a rule in its "Model" item, part of the "How it was built" section: "Anything built before a launch must be re-run on the public model before it lands here." The same item asks authors to list the publicly available model or models they used and to refer to each by its public name. An author whose demo was put together ahead of a launch therefore runs it again on the public model first, and records that public model's name in the README.